**Q: Can I talk to my Claude Managed Agents from Claude Code or Claude Desktop? And would the MCP example set up agents for me?**

The `mcp-server-typescript/` quickstart in Anthropic's claude-quickstarts repository handles the first part. It wraps the Sessions API as nine MCP tools, so Claude Desktop, Claude Code, or claude.ai can list the agents in your workspace, start sessions, and relay messages to them. Eight tools map 1:1 to endpoints. The ninth, `wait_for_idle`, turns the event stream into one request/response call.

It creates no agents of its own. For access control, the HTTP entrypoint binds loopback by default, and `ALLOWED_AGENT_IDS` limits which agents a bearer-token holder can reach.